**A colleague called our Claude effort results "steep." What does that mean, and what are the alternatives?**

It describes the curve you get by comparing quality and cost across `output_config.effort` levels on the same tasks and model. There are three readings:

- **Flat:** the lower setting handles this workload, so the extra spend isn't buying results.
- **Steep:** the higher setting is earning its cost, and you now have a measured number for that where you previously had a worry.
- **Mixed:** some tasks flip between passing and failing across settings, and you should name which ones.

On a single run, a gap of a task or two in pass rate, or cents in mean cost, is within noise, so repeat the trials before labeling a close result.